A mockup for an event-ticketing platform shows "Paying with: [organization name]" and a "Disconnect" button once a promoter agrees to cover their own Claude usage. The developer needs to know which returned values can power that screen.

With Linked billing on Claude Platform (beta), the back end trades the approval's code for these values:

| Value | Purpose | Storage |
| --- | --- | --- |
| `connection_id` | Identifies the connection, so the back end can end it later | With the customer's record |
| `access_token` | The customer's own token | As a secret |
| `refresh_token` | Gets new access tokens; returned only if the app asked for the `offline_access` scope | As a secret |

The stored `connection_id` is what the disconnect button relies on. The organization label can't come from this exchange, because the response doesn't say which Claude organization the customer linked.